**Q: Building an MCP client. When a server asks me to run an LLM call for it, can I just fire it off silently in the background?**

You shouldn't. When a Model Context Protocol server sends `sampling/createMessage`, the request asking your client to sample an LLM, the client should tell the user before sampling begins. This keeps a human in the loop: the user gets a chance to inspect what the server is asking for and then decides whether to approve it. So the order is to inform the user, let them look at the request, and sample once they approve.

This guidance is in specification version 2026-07-28, where sampling is also marked deprecated (SEP-2577) and kept in the specification for at least twelve months.